# Briefing: Principles and Tips Behind the design-system Skill

**Subject.** This briefing covers the guidance in the design-system skill, which ships in the Design plugin of Anthropic's knowledge-work-plugins repository.

**What the guidance applies to.** The skill treats a design system as three parts. Design tokens are atomic values that define the visual language, components are reusable UI elements, and patterns are common UI solutions that combine components.

**Four principles.**

1. *Consistency over creativity.* The system exists so that teams don't reinvent the wheel.
2. *Flexibility within constraints.* Components should be composable, not rigid.
3. *Document everything.* In the skill's words, "If it's not documented, it doesn't exist."
4. *Version and migrate.* Breaking changes need migration paths.

**Related measures in the audit.** The skill's audit template includes a token coverage table that compares defined tokens with values hardcoded in their place. It looks for instances of hardcoded hex under colors, arbitrary values under spacing, and custom fonts or sizes under typography. A second table, component completeness, rates each component on its states, variants and docs and assigns a score out of 10, so documentation is one of the three things marked for every component.

**Three tips for teams.** An audit should come first, so that a team knows where it is before deciding where to go. Documentation is best written during the build, because the skill holds that it is easier to document a component while designing it. Coverage takes priority over perfection, which the skill sums up as "80% of components documented beats 100% of 10 components."